**Why Claude Code can stall behind a gateway**

If Claude Code appears stuck while waiting for a reply through an LLM gateway, the gateway's stream handling is one thing to inspect. The client consumes streaming inference responses one event at a time, at the moment each event shows up. A gateway that collects the whole response first and only then sends it leaves Claude Code with nothing to read in the meantime. That gateway behavior is full-response buffering.